A product lead at a wealth management startup is planning an assistant for advisers who review company presentations all day. Those presentations mix written bullet points with graphs, and she worries that she needs one system for the words and another for the pictures.

PDF support in the Claude API covers both. When Claude processes a PDF document, the feature uses the extracted text as well as vision, so the written content and the visual elements of a slide are both available. That suits chart-heavy material such as slide decks, a critical source of information in many domains, financial services among them.

Her team encodes each presentation as base64 and sends it in a `document` content block with `"media_type": "application/pdf"`, followed by a `text` block holding the adviser's question. The Claude Cookbook recipe of March 3, 2024 put the total at 100 pages across all documents per request.